**Q: A partner at our private equity firm told me Anthropic's guide only covers using Claude on the deal itself and has nothing for after we own a company. True?**

That is mistaken. Anthropic's guide "The AI Investment Firm" does put the starting points for private equity on the deal side: it recommends beginning with Claude on data-room reading, the deal model and the investment-committee memo. But the two processes it names as distinctive to private equity both concern portfolio companies. One is portfolio monitoring across companies. The other is bringing the firm's playbook into the portfolio companies. The guide's private equity entry therefore covers deal work as the place to start and portfolio work as what sets the strategy apart.